**What does a computer use request look like for Claude Opus 5.6? Do I still pass the screen size and the beta header like I did on Claude Opus 5?**

Neither is sent anymore. On the Claude API, remove the old version's beta header, such as `computer-use-2025-11-24`, and declare the `computer_toolset_20260801` toolset by its type alone. The entry takes no `name`, and it has no display dimensions like `display_width_px` or `display_height_px`. In the Python SDK:

```python
client.messages.create(
    model="claude-opus-5-6",
    max_tokens=4096,
    tools=[{"type": "computer_toolset_20260801"}],
    messages=[{"role": "user", "content": "Open the display settings."}],
)
```

This call uses `client.messages.create`, whereas a `computer_20251124` request on Claude Opus 5 used `client.beta.messages.create` with a `betas` list.